"Webhook processor down" appears in the fallback matrix of the Zoom plugin's distributed meeting architecture, part of the anthropics/knowledge-work-plugins repository. The matrix gives each failure a primary response and a fallback. When the processor is unavailable, the primary response is to buffer events in the queue. The fallback is a dead letter queue (DLQ), which holds failed messages, plus a replay job.